**When to stop retrying and contact support**

Repeated failures that originate inside Anthropic's systems are a matter for support, and the report should quote the request ID of the failing Claude API call. Before any repeat attempt, look at the response headers: `x-should-retry: false` means the request shouldn't be retried. The Claude API labels this kind of unexpected internal failure with status 500 and the error type `api_error`.